**Q: Do I need to set `/autocompact` again in every new cloud session of Claude Code on the web, or does my size stick?**

Usually it sticks. According to the Claude Code 2.1.345 release notes (December 10, 2026), the size you set with `/autocompact` in Claude Code on the web became saved for most of your later cloud sessions on the same model. Two limits are worth remembering: it covers most sessions, not every one, and it was stated for sessions on the same model. In a terminal or VS Code, this needs v2.1.340 or later, which you can check with `claude --version`.